Users of a grant-finding app for small theaters sometimes ask open questions ("which arts funds are open this spring?") and sometimes paste a link to a funder's page. The app runs on self-hosted Claude Managed Agents, and the developer has to pick the inference provider that answers the server's model calls.

Two web tools are in play once web tools are turned on, and their provider lists differ by one entry. `web_search` works with `anthropic` (the Claude API), `vertex`, `foundry`, and `gateway` (your own model gateway) set to the `anthropic-messages` format. `web_fetch` works with `anthropic`, `foundry`, and `gateway` in that same format, but not with `vertex`.

To get both tools, the developer chooses `anthropic`, `foundry`, or an `anthropic-messages` gateway. With `bedrock` or another gateway format neither tool is available, and agents run without an unsupported tool and raise no error.